**Q: What are the "4Ds" in the pK-12 trainer kit?**

They are Delegation, Description, Discernment, and Diligence. These four parts make up the 4D Framework, and the workshop kit in AI Fluency for pK-12 Train the Trainer is built around it. In that Claude Academy course, pK–12 educators receive a slide deck, a facilitator guide, and a learner workbook with grade-band exercises, all grounded in the framework. When you run the workshop for your colleagues, the 4D Framework is what you guide them through.